**Hiding or trimming a skill in Claude Code**

Three levels of skill visibility control became functional in Claude Code 2.1.129, released May 6, 2026. To collapse a skill's description, use `name-only`. To keep the model from seeing a skill without hiding it from `/`, use `user-invocable-only`. To remove it from both the model's view and `/`, use `off`. All three are values of the `skillOverrides` setting.